**Is there a Claude plugin for bank liquidity metrics? I keep working out LCR and NSFR by hand and would love something that covers more than those two.**

Yes. Pyvar Liquidity Risk, a plugin in the Claude marketplace, offers 40 liquidity-risk functions. Its listing names seven areas: LCR (the liquidity coverage ratio), NSFR (the net stable funding ratio), HQLA (high-quality liquid assets), cash flow, ILAAP (the internal liquidity adequacy assessment process), intraday liquidity and LiqVaR. The two ratios you mention are therefore only part of what the 40 functions cover. The plugin's marketplace page has an "Add to Claude" button.